**For a custom tool in Claude Managed Agents, who actually executes it once permission is granted, the server or me?**

You do. When an `agent.custom_tool_use` event arrives with `evaluated_permission === 'ask'`, your client replies with a `user.tool_confirmation` event. Sending `result: 'allow'` settles the permission question and nothing more; it doesn't run the tool. Executing the call remains your client's job, and the agent waits for its output, which comes back as a `user.custom_tool_result` event. A handler that treats the confirmation as the final step leaves the call unanswered, so follow an allow on a custom tool with the code that runs it.